# Troubleshooting: Resumable Messages on a message thread

These entries apply to Claude API requests that combine message threads with Resumable Messages, the beta feature that continues a paused turn from a resumption token.

**The continue request returns an `error_code` starting with `thread_`.** Use the thread error table. Where you resume with the full conversation, in a new thread or without `thread`, send everything: `system`, `tools`, earlier turns and complete blocks, along with the same token and beta headers as before. The restriction on fields that can change holds in a new thread as well.

**You received a newer response while recovering.** Process it as the turn's next response. If it is paused, switch to its token and keep using that one.

**You are unsure the continue request is well formed.** It should continue from the latest paused response, with `thread.type` set to `continue` and `previous_message_id` naming that response. It has empty `messages`, includes the token in `resumption`, and leaves out `system` and `tools`. Both `message-threads-2026-08-12` and `resumption-2026-10-08` belong on every request of the thread.

**The token is valid but the thread's storage has expired.** Server storage for a thread runs out well before the token. Your own copy of the conversation and complete blocks is what lets you resume.

**A turn ended with no complete block and you won't resume it.** Keep its `assistant` message in your copy of the conversation, with empty `content`.

**An SDK tool runner stopped at `max_tokens` or the server timeout.** That is expected without automatic resuming. On the SDK thread helper, either start a new tool runner on the thread or send a request without messages, and the helper attaches the token. With automatic resuming, both helpers continue the turn themselves.